**Beginner here. Before a quick trial of self-hosted Claude Managed Agents without a database, must I come up with a server API key myself?**

You don't have to. With `store.backend` left at its default, `memory`, the `server.api_key` setting (`CMA_SERVER__API_KEY`) can stay unset. The server then generates a key, saves it in a file, and logs that file's path, so look in the log for the path and read the key from the file.

This applies to the `memory` store only, whose data a restart erases. Under `store.backend: postgres`, you must set `server.api_key` unless `auth.refuse_server_api_key` is `true`.